# Self-test: prompt caching on Claude Platform

Prompt caching stores a processed prompt prefix, marked with `cache_control`, so that later Claude Messages API requests can reuse it. Decide whether each statement is true before reading the answer.

**1. Another organization sending the same prompt can read my cache entry.**
False. Keys are cryptographic hashes of the prompt up to the cache control point, so access requires an identical prompt, and even then caches never cross organizations. Some platforms add isolation between workspaces of one organization.

**2. Only explicit breakpoints are eligible for zero data retention (ZDR).**
False. Automatic and explicit caching are both ZDR eligible. The raw text of prompts and Claude's responses is not stored, except when a model's own data retention requirements apply or when needed to comply with law or combat misuse.

**3. Cached data is written to storage at rest.**
False. The KV (key-value) representations and the hashes of cached content are kept only in memory.

**4. An entry vanishes at the exact second its lifetime ends.**
False. The 5-minute standard and 1-hour extended figures are minimums. Deletion afterward is prompt but not immediate.

**5. An entry in steady use can outlast five minutes.**
True. The default 5-minute lifetime is refreshed whenever the content is used, and the 1-hour option exists for cases where that is too short.

**6. An API call can flush the cache.**
False. No manual clearing exists, and prefixes expire by themselves after at least 5 minutes of inactivity.

**7. Some applications benefit from all four breakpoints.**
True. Marking tools, reusable instructions, retrieval (RAG) context and conversation history separately suits multi-tool agent systems, RAG over large document contexts, long-running conversations that must maintain context, and prompts whose parts are optimized independently.